**Editing an existing `ClaudeBedrockAccess` role**

`ClaudeBedrockAccess`, the IAM role used by the Claude Office add-in for Bedrock, may already exist when the setup runs. In that case its trust policy's `aud` (audience) condition must list the app's client ID. The command for changing it, `aws iam update-assume-role-policy`, replaces the whole trust policy, so the edit should begin from the current document, which this command reads:

```bash
aws iam get-role --role-name ClaudeBedrockAccess --query Role.AssumeRolePolicyDocument
```